In the Python SDK, a default client created with `anthropic.Anthropic()` receives no key in code, so its credential comes from the environment. The CLI obtains its key the same way. To call the Rate Limits API in the Claude Admin API from either one, place the Admin API key in the environment variable they read, `ANTHROPIC_API_KEY`.